**Tiny prompt, worth caching?**

*About 300 tokens of instructions, reused on every request to Claude Opus 5.5. Cacheable?*

Not at that size. With prompt caching on Claude Opus 5.5, the minimum cacheable prompt length is 512 tokens, and 300 tokens is below the line. The threshold is counted in tokens, so check a token count and not a word or character count.

Once a prompt reaches 512 tokens, it is long enough to cache. On Claude Opus 5.5, a cache read then costs $0.20 per million tokens against the $4 base input price, while writing to the cache costs $5 per million tokens for the 5-minute option or $8 for the 1-hour option. The 512 figure is the minimum stated for Claude Opus 5.5 specifically.